The ticket-triage skill in Anthropic's customer-support plugin gives two related best practices on internal notes for a support ticket. The notes should help the next person pick up context quickly. They should also include what has already been checked or ruled out, and the skill's stated purpose for that detail is to avoid duplicate investigation once the ticket is routed.